Windsor.ai for Paid Media, a Claude marketplace plugin, can build and adjust Google Ads accounts. It creates Search campaigns, ad groups, responsive search ads, sitelinks and callouts. It pauses or enables campaigns, ad groups and ads, adds, pauses or removes keywords, adds or removes negative keywords, and builds Customer Match lists. According to the listing, Claude asks for confirmation of each change, and new campaigns and ads start paused or as drafts.